**Q: I came across something called skill-creator in Anthropic's plugin repo. What does it do, and where are its JSON file formats written down?**

skill-creator is a plugin in Anthropic's GitHub repository `anthropics/claude-plugins-official`. It has three jobs: creating new skills, improving existing skills and measuring skill performance. Its README suggests it for building a skill from scratch, updating or optimizing one, running evals to test a skill, or benchmarking performance with variance analysis.

The file formats are defined in a reference file inside the plugin, `skills/skill-creator/references/schemas.md`. That document gives the JSON schemas skill-creator uses, including `evals.json` (the evals for a skill), `history.json` (version progression in Improve mode), `grading.json` (the grader agent's output) and `metrics.json` (the executor agent's output).